**Our Slack channel is set so Claude responds on its own, but lately it ignores new posts. Broken?**

Probably not. When Claude Tag hasn't posted in a channel for a while, it may stop reading new messages there. Threads it's already part of are the exception, and it keeps reading those. Mention `@Claude` to get its attention again.

This behavior applies only to channels set to **Respond automatically** that aren't attached to on-call. If your channel uses a different setting or is attached to on-call, this isn't the explanation for the silence.